**Q: A user went over the cap we set with `inferenceMaxTokensPerWindow`. Isn't that supposed to be a hard stop?**

Not in every case. In Claude Desktop on 3P, version 20.12914.0 or later, when a user reaches that token budget, Claude finishes its current answer and the steps in it, then stops before its next request to the model. Usage can therefore go over the budget.

Claude does stop at once in these situations:

* in the user's other chats and sessions
* in sessions over SSH or in WSL
* while another message from the user is waiting
* while Claude has work running in the background